Claude Opus 4.5, Claude Opus 4.1, Claude Sonnet 4.5, and Claude Haiku 4.5 each have a 200k-token context window on Amazon Bedrock's `bedrock-runtime` endpoint, which serves the InvokeModel and Converse APIs. Newer models get more room on the same endpoint: Claude 4.6 and later models have a context window of 1M tokens, five times the size offered by those four models.